**Validating a vault's MCP OAuth credential in the Claude API beta**

To validate an MCP OAuth credential that sits in a vault, a Claude API beta client takes the credential's path, which combines the vault's ID and the credential's ID, adds the segment `mcp_oauth_validate`, and sends the request with the `POST` method:

```
POST /v1/vaults/{vault_id}/credentials/{credential_id}/mcp_oauth_validate
```

The operation follows the other vault credential endpoints in Anthropic's beta reference, where its title is Validate an MCP OAuth Credential.